Both Helm charts are on the new release, the server chart first and the sandbox chart second, and you're about to test your upgraded self-hosted Claude Managed Agents deployment on Kubernetes. Whether anything is left to do depends on how you connect to the server. If your route to it is a forwarded port, one step remains: restart your `kubectl port-forward` command, then go on to start a test session.